Leila maintains the shipping instructions for an online bookshop's agent. She has a twelve-page delivery policy and a large table of regional rates, and most conversations need neither. Pasting both into the instructions would make them very long.

For long material like this, the skill template in Anthropic's single agent loop kit has a "Reference" section. A skill is a set of instructions that the main agent loads on demand. The template, at `skill/templates/skill-template.md`, says that policies, tables and specs go in files in the skill's folder, and the "Reference" section links to them. The reason is that the files are then read only when needed. The template's own wording shows the shape:

```markdown
## Reference

Link files in this folder for long material (policies, tables, specs), so they are only
read when needed: `reference/policy.md`.
```

Leila saves the delivery policy as `reference/policy.md`, puts the rates table in a second file in the folder, and links both.